**Who speaks where in a Claude API request**

Two parties supply input to Claude. The user asks questions. The operator, meaning the application that makes the API call, sets instructions. The Anthropic Python SDK gives each party a place in `client.messages.create`.

User turns go in `messages`, a list of dictionaries that each have a `role` and a `content` key. A request with a single user turn looks like this:

```python
import anthropic

client = anthropic.Anthropic()
response = client.messages.create(
    model="claude-opus-5-6",
    max_tokens=16000,
    messages=[{"role": "user", "content": "What is the capital of France?"}],
)
```

Operator instructions have two possible homes. The first is the top-level `system` parameter, which holds the system prompt that applies from the opening turn:

```python
response = client.messages.create(
    model="claude-opus-5-6",
    max_tokens=16000,
    system="You are a helpful coding assistant. Always provide examples in Python.",
    messages=[{"role": "user", "content": "How do I read a JSON file?"}],
)
```

The second home is a `{"role": "system", ...}` entry inside `messages`. It exists for instructions that arrive once the conversation is under way, and only some models accept it. It is no substitute for the opening prompt, since such an entry is not allowed as `messages[0]`.

Claude's reply comes back in `response.content`, which is a list of content block objects rather than a string. The list can mix `TextBlock`, `ThinkingBlock`, `ToolUseBlock` and other kinds, so code should look at each block's `.type` before it touches `.text`:

```python
for block in response.content:
    if block.type == "text":
        print(block.text)
```